**Decision guide: shaping what a Claude Code terminal session shows**

**You want IDs from the conversation, such as issue keys, to become links.** Use footer badges. The `footerLinksRegexes` setting (user or managed settings) matches regexes against tool results and Claude's responses and shows a clickable badge below the input box, with no script involved. The footer holds at most 5 badges: newer matches push out the oldest one, and `/clear` removes them. Plan on the badges showing recent IDs and not every ID from the session.

**You want a row whose content is computed from session data.** Use a custom status line, which is driven by a script that works out its own content.

**You want both.** Configure both. When a custom status line exists, footer badges render alongside it.

**Claude's answers run too wide to read on a large terminal.** Set `maxProseWidth` in any settings file, on Claude Code v2.1.282 or later. Paragraphs, headings, lists, and blockquotes wrap within the number of columns you give, a whole number of at least `40`. Tables and code blocks aren't narrowed and still use the full terminal width.

**You run several shell commands with the `!` prefix and want to discuss them together.** Set `respondToBashCommands` to `false` in any settings file. The output of each command then enters the context without a reply from Claude. Leave the key at its default of `true` if you want the output added to the conversation and answered each time.

```json
{
  "maxProseWidth": 80,
  "respondToBashCommands": false
}
```